**How to ask Claude for a debate practice tool**

These steps produce an interactive debate simulator as a Claude artifact, a tool that Claude builds in the conversation for you to use.

1. **State the topic and what you have heard so far.** Tell Claude your debate topic and any arguments you have already encountered.

2. **Ask for the simulator and for feedback.** Request an interactive simulator and specify that you want performance feedback after each round.

3. **Set the level of opposition.** Say plainly that you want a hard opponent. One wording is: "Can you create an artifact where I can practice debating any topic against the strongest possible opponent? Make it genuinely tough - I need practice against the best case for the other side, not weak strawman arguments."

4. **Put the research ahead of the practice.** Don't jump straight into the tool. Add the line "Show me the research brief first, then create the simulator." Reading the brief gives you time to understand the strongest opposing arguments before you have to defend your position against them.

5. **Describe the look you want.** For distinctive styling, tell Claude about your favorite brands, design works or aesthetic preferences. You can also paste in code snippets from designs you like.

6. **Answer the permission request.** The first time the artifact uses Claude, you see a request and choose whether to allow it. Allowing it lets the artifact use Claude's reasoning, so the simulator can generate counterarguments and evaluate your responses in real time, all within the tool itself.